Reusing a Zoom access token instead of fetching one for every call requires tracking when it expires. The approach in the partner-built Zoom plugin's authentication-flows guide adds `expires_in` to the current time, keeps a 60-second buffer, and asks Zoom for a fresh token once that buffer is reached. In Python the two relevant pieces are:

```python
if self.token and time.time() < self.token_expiry - 60:
    return self.token
```

```python
self.token_expiry = time.time() + data['expires_in']
```

The class that does this is `ZoomS2SAuth`, built from an account ID, client ID and client secret, and also given in Node.js.